**Who has to support `server/discover`**

`server/discover`, the Model Context Protocol (MCP) request in which a client asks a server for its supported versions, capabilities and metadata, places different obligations on the two sides in protocol version 2026-07-28. Servers MUST implement it. Clients MAY call it, yet nothing requires them to. The call is optional for clients because version negotiation can also happen inline, through the `_meta` object carried on each request.